**Deleting `speed` in retry code: effect on speed and on a credit token**

Deleting `speed` from a refused fast mode request has two effects when your own code resends it to another model on the Claude API. The retry runs at standard speed, and a credit token stays valid. The opposite edit isn't safe for the token: adding `speed` to the retry does not keep a credit token valid.